The summarizer in Claude's on-demand compaction (beta `compact-2026-09-04`) is the call that runs when a request includes `"compaction": {"type": "summarize"}`. It reads the whole conversation you send, and earlier thinking is part of what it reads. That holds whether the API's default prompt is used or you replace it with a custom `instructions` string. The call also runs under the same safeguards as any other request to the Claude API.